At a hotel group's reservations center, Yusuf plans staffing. Tickets are only part of his picture, since many guests reach his team through other channels such as chat. He wants to find out whether the plugin linking Zendesk and Claude goes beyond tickets.

Among the tools listed for Zendesk MCP Bridge, the Claude marketplace plugin that brings live Zendesk Support workflows into Claude, four concern chats and Talk. Each carries the prefix `C_zendesk-public-api_`:

```
C_zendesk-public-api_get_chat
C_zendesk-public-api_list_chats
C_zendesk-public-api_get_talk_account_overview
C_zendesk-public-api_get_talk_current_queue_activity
```

The first pair is named for chats, one to get a chat and one to list chats. The second pair is named for Talk, with one for the account overview and one for current queue activity. Yusuf would reach them through his existing Zendesk account and permissions, after enrolling in the Zendesk Bridge Open EAP, which the plugin requires.